`mcp_servers` and `container` have to be included on every request of a Claude API message thread (beta) that uses them. The thread keeps the conversation, `system` and `tools`, but the API does not store MCP server URLs, MCP authorization tokens, or the container `id`. Each server's authorization token is allowed to change from one request to the next, while the rest of `mcp_servers` stays fixed.